Color Palette Generator is a plugin for Claude, listed in the claude.com marketplace and made by Pagespool. It produces a palette of up to eight colors that fit together. A user can start in one of two ways: by giving a single color to build around, or by giving an idea. Eight is the upper limit, so a palette may contain fewer colors than that.